**How can I tell whether Claude is actually connected to ActVox without changing anything?**

Run /actvox-status, a slash command in the ActVox plugin for Claude. It does two things: it checks the ActVox connection, and it shows what the workspace holds. According to its description in the Claude marketplace, it "Changes no pages, tasks or comments," so those three kinds of content stay as they were after you run it. If you want to see the tasks and @mentions waiting for the agent, the plugin's /actvox-inbox command lists those and leaves each one as it is.